Several conversation turns fit on one `ant` CLI command line when each turn gets its own flag, listed in conversation order. Here Claude Opus 5.6 receives a greeting, a reply and a follow-up through the Claude Messages API:

```bash
ant messages create \
  --model claude-opus-5-6 \
  --max-tokens 1024 \
  --message '{role: user, content: "Hello, Claude"}' \
  --message '{role: assistant, content: "Hello!"}' \
  --message '{role: user, content: "Can you describe LLMs to me?"}'
```

The repeated flag is `--message`. The other option puts `model`, `max_tokens` and `messages` into a YAML body after `ant messages create <<'YAML'`.